To change some settings of an existing workload identity federation rule through the Claude API, send a POST request that carries the rule's ID in the URL and the new values in a JSON body. The update is partial, so the body does not have to restate the whole rule. The path is `/v1/organizations/federation_rules/{federation_rule_id}`, where `federation_rule_id` picks the rule, and the beta operation behind it is named Update Federation Rule. Callers authenticate with an `org:admin` OAuth access token.